**Decision Guide: Matching a Problem to a Claude Code Practice Used at Anthropic**

Each entry pairs a problem with the practice an Anthropic team used for it, as reported by Anthropic on July 24, 2025, in "How Anthropic teams use Claude Code."

**If a newcomer cannot tell where dashboard data originates,** supply the whole codebase. New data scientists on the Infrastructure team did so to get productive quickly. Claude went through the CLAUDE.md files, singled out those that were relevant, explained how data pipelines depended on one another and showed the upstream sources behind dashboards, taking the place of traditional data catalog tools.

**If edge cases keep appearing during development,** map them earlier. The Product Design team unexpectedly found Claude Code useful for charting error states, logic flows and system statuses at the design stage. Anthropic reported better initial designs and hours of later debugging saved.

**If an incident is under way,** provide stack traces and documentation. Security Engineering used these inputs to trace control flow, and problems that typically needed 10-15 minutes of manual scanning were solved 3x as quickly.

**If documentation is spread over many places,** condense it. The same team had Claude turn multiple documentation sources into markdown runbooks and troubleshooting guides, then used them as context when debugging production issues. Anthropic described this as often more efficient than searching full knowledge bases.

**If a large batch of ads needs review and rewriting,** build an agentic workflow. Growth Marketing's version used two specialized sub-agents to process CSV files containing hundreds of ads, flag underperformers and write new variations that respected strict character limits. Hundreds of new ads arrived in minutes instead of hours.